**Q: Is submitting to Claude's directory limited to certain companies? And are the rules different if I submit a plugin instead of a connector?**

Anyone on a paid Claude plan can submit through the developer portal at claude.ai/directory/manage. Any paid plan counts, so check that your account has one before you begin.

There are also role and organization requirements, which the Claude help page "Who can submit to the directory" lists together with the plan requirement. These plan, role and organization requirements are the same for connectors and plugins, so an account that can submit a remote MCP server to the Connectors Directory can also submit a plugin. For a connector, select **Submit new** in the portal and choose **MCP connector**.